A conference attendee has inherited a tangled inventory assistant in a hands-on exercise and wants to know how she will tell whether her changes help. The exercise is StockPilot, "Compose multi-agent systems with Skills and MCP", Workshop W5 at Code with Claude 2026, kept in the `agent-decomposition/` folder of Anthropic's anthropics/cwc-workshops repository. Those materials are not maintained.

StockPilot checks its agent with 12 eval tasks, which are graded test jobs, numbered R1 through R9 and F1 through F3. Each task is paired with a business outcome at stake, such as ordering the right amount or catching a top-seller stockout in time. To run all 12 against the original agent on the raw Messages API, she uses this command, which takes about 9 minutes locally:

```bash
uv run evals --agent before
```